A skill just uploaded in a Claude Enterprise organization is normally unavailable for the 1–2 minutes that a scan usually lasts, and during that time it carries the mark **In review**. If the scan can't finish, the skill stays unusable, a banner reports the incomplete scan, and the mark is **Not reviewed**. These are the still-scanning and couldn't-finish states of skill and plugin security scanning.